A code-audit dashboard draws a progress bar from the input tokens its backend has sent. The developer assumes the bar matches the allowance Claude is working against.

The two figures measure different things. Task budgets are a Claude API beta feature (header `task-budgets-2026-03-13`, models including `claude-opus-5-6`) that gives Claude a token countdown for an agentic loop, and the countdown does not recount resent messages.

Take a three-request audit with `task_budget` in `output_config` set to `total: 100000`. The client sends about 20, 7,800 and 13,000 input tokens, roughly 20,820 altogether. Only 19,000 tokens count against the budget. The original user message travels three times and the first assistant message twice, yet each is counted once.

Summed payloads therefore make a poor gauge for his bar. The API cannot supply the figure either: the countdown is visible only to the model, and the response `usage` object has no remaining-budget field.